Fatima wrote a dozen in-house commands for her team's Claude Code setup and wants to know which ones get used. Her usage chart lists `compact` and `debug` by name, but all of her own work is lumped into one bar labelled `custom`.

That chart reflects the `command_name` attribute of Claude Code's `claude_code.user_prompt` OpenTelemetry event, which is set when a prompt invokes a command. Built-in and bundled command names are emitted as-is. Custom, plugin, and MCP command names collapse to `custom` or `mcp` unless tool details are enabled:

```bash
export OTEL_LOG_TOOL_DETAILS=1
```

With that variable set, her commands appear under their own names. She should also group aliases herself: an alias such as `reset` is emitted as typed and is not converted to the canonical command name.